Claude Tag is available on Team and Enterprise plans. The product is a Slack integration that runs `@Claude` in a team's channels as the organization's shared identity, so that anyone in a channel can tag it into a thread and assign it a task. Before planning a setup, an organization should confirm that it is on one of those two plans.